Capture of local sessions for the Compliance API, available to Claude Enterprise organizations, takes place at Anthropic rather than on the endpoint device. Anthropic records each conversation server-side as its requests arrive at the Claude API. The user's machine gets nothing installed on it, and the only material collected is the set of requests the client was already sending to the Claude API.